**Glossary of MCP tunnel traffic terms for Claude Enterprise**

**MCP tunnel.** The connection through which Claude reaches MCP servers that run in your network.

**Content delivery network (CDN).** Anthropic's network in front of Claude. A member's tool arguments and results pass through it between the app and Anthropic, like any other Claude request or response. The request crosses the CDN a second time on its way from Anthropic to your proxy.

**Tunnel client.** The component that opens the outbound TLS connection over which requests reach your proxy.

**Connect token.** The credential that authenticates the tunnel client's connection. A client with no valid token can't receive the tunnel's requests. Someone who steals this token and nothing else can pull requests toward their own tunnel client, and those requests can fail, but the thief can't read them.

**Proxy.** The component that decrypts each arriving request and forwards it to an MCP server, which is the third and last hop.

**CA certificate.** A certificate authority certificate of the tunnel. Anthropic verifies the proxy's server certificate against the ones that aren't revoked or expired, and it won't connect to a tunnel that has none. You keep the private keys of both the CA and the server certificate.

**Route.** The path from the proxy to an internal host and port. With `http://`, the decrypted request continues without encryption. With `https://`, the hop is encrypted, and the proxy settings need a CA setting.

**OAuth.** The sign-in that you should require on every tunneled MCP server, in line with the MCP authorization specification. It guards MCP tools against unauthorized use by traffic that has got as far as the server. Some deployments may also need OAuth sign-in set up through the tunnel.